An interior design studio sends floor plans to Claude as PDFs. Its developer is weighing a move from `claude-haiku-4-5-20251001` to `claude-opus-5-6` and wants to know whether the ceiling on picture tokens per page rises with the switch.

The ceiling stays the same. Under PDF support in the Claude API, every page becomes an image, and that image consumes no more than 1,568 visual tokens on any Claude model. The cap exists because the API fits page images within the limits of the Standard resolution tier.

A 10-page plan set therefore uses at most 15,680 visual tokens with either model. The figure covers images only. Extracted text is counted separately, and typically runs 1,500–3,000 tokens per page depending on how dense the content is.